A missing `python3` or a failing report script does not stop a status check in the Code Modernization plugin. Claude is told to note the problem in a single line and continue, because regenerating the HTML report is treated as a convenience. The script involved is run like this, with `$system` standing for the system being modernized:

```
python3 "${CLAUDE_PLUGIN_ROOT}/scripts/build_report.py" $system
```

Refreshing `analysis/$system/REPORT.html` this way is the only change that `modernize-status` makes; otherwise it only inspects.